**Microsoft Graph consent for Claude for Outlook**

Microsoft Graph is how the Claude for Outlook add-in reads mail and calendar data. Using it requires a consent grant that is given once and covers the whole Microsoft 365 tenant. This grant is separate from deploying the add-in through Integrated apps in the Microsoft 365 Admin Center. Either of two roles can give it: a Global Administrator or a Cloud Application Administrator.